**Q: Shared line appearances are probably covered by the shared line group list scope in Zoom Phone, aren't they?**

They are listed separately. In the granular OAuth scopes reference bundled with the Zoom plugin for Claude, found in the GitHub repository anthropics/knowledge-work-plugins, Shared Line Appearance is its own table with a single endpoint. "List shared line appearances" uses `phone:read:list_shared_line_appearances:admin` or `phone:read:list_shared_line_appearances:master`.

The listing of shared line groups is a different endpoint in a different table, mapped to `phone:read:list_shared_line_groups` with the `:admin` or `:master` suffix. For the appearances list, request the scope whose resource is `list_shared_line_appearances`.